**What's the precondition for `defer_loading` plus `tool_addition`?**

*Experienced with the Claude API, new to this beta. I want to introduce a file reader into running conversations.*

`tools` must already contain a non-deferred tool. A plain addition to `tools` counts as an edit for the preserved-thinking check, which requires earlier history to be unchanged. The way around it is to append the reader with `defer_loading: true` and announce it with a `tool_addition` block, under the beta `mid-conversation-tool-changes-2026-07-01`.

A conversation without a non-deferred tool can't use that method. There, do everything in one request: add the reader as a regular tool, move the untrusted file's text out of `system` or the opening message, and delete all earlier `thinking` and `redacted_thinking` blocks. Do it once, between tool rounds, and record the strip.